**Q: I've written plenty of injected scripts over the years, so I expect JavaScript run through Claude's browser toolset needs a `return` at the end to hand a value back. Does it?**

It doesn't, and `return` must not be used. The `javascript_exec` action in the Claude Messages API browser toolset runs code in the page context and gives back the value of the last expression. The API reference puts it this way: "Write the expression you want evaluated — do NOT use `return`." Code run this way can reach the DOM, `window` and page variables. In a `BrowserJavaScriptExecInput`, the action's input type, the code ends on a bare expression:

```json
{ "text": "typeof window" }
```

Writing `return typeof window` would break the rule.